A data engineer searches for a well-known AI startup by the name on its website and gets nothing back. Some well-known brand names don't match S&P Global's legal entity names. The sector seed reference (`sector-seeds.md`) in the S&P Global plugin's funding-digest skill, from the anthropics/financial-services repository, includes an alias table to use when a brand name returns empty results from `get_info_from_identifiers`:

| Brand Name | S&P Global Legal Name | company_id |
|---|---|---|
| Together AI | Together Computer, Inc. | C_1860042219 |
| Character.ai | Character Technologies, Inc. | C_1829047235 |
| Runway ML | Runway AI, Inc. | C_633706980 |
| Adept AI | Adept AI Labs Inc. | C_1780739313 |
| xAI | X.AI LLC | C_1863863313 |

If the engineer's empty search was for xAI, the name to try next is X.AI LLC.